The bash tool and the code execution tool in the Claude API run in different places. When a developer uses both, Claude has access to two separate execution environments. The bash tool's commands run in the developer's local bash session, while the code execution tool uses Anthropic's sandboxed container. No state is shared between the two, and Claude can be prompted to distinguish one environment from the other.